While wiring up a farm-management app, a Java developer tries to fetch a file stored on Claude Platform as `file_abc123`. He expects a typed object like the `Message` that `client.messages().create(params)` gives back, and he cannot work out which class to declare for the result.

File content is an API response that isn't necessarily parsed as JSON. For responses of that sort, the Anthropic Java SDK defines methods that return a binary response, typed as `com.anthropic.core.http.HttpResponse`. Downloading a file by its ID is one of them:

```java
import com.anthropic.core.http.HttpResponse;

HttpResponse response = client.files().download("file_abc123");
```

The content is reached through `response.body()`. From there the developer can copy it to disk with `Files.copy` or transfer it to an `OutputStream`, opening the response in a try-with-resources block for either one.